Kwame wrote a nightly sync job that copies each customer's key and bucket settings for Claude on Google Cloud's Agent Platform into an internal database. To save work, it skips any record whose timestamp hasn't moved.

That shortcut misses some changes. The job calls the Claude API's beta endpoint `GET /v1/user_profiles/{user_profile_id}/providers/google/data_controls` (header `anthropic-beta` with `google-managed-data-controls-2026-09-01`). On the Google-managed data controls object it returns, `updated_at` is an RFC 3339 timestamp of when an update last changed a control or a region's status last changed.

Three events don't move it: a region that starts or stops reading `suspended`, a change to `last_checked_at` alone (when a region last got a successful answer from Google Cloud KMS for the key), and the removal of a retired entry. To catch those, Kwame compares each region's status `type`, `last_checked_at`, `retired_keys` and `retired_buckets` directly.